Before an MCP client can get a token, it has to learn which authorization server, the party that issues access tokens, goes with a protected MCP server. It finds out by sending a tokenless request and receiving HTTP 401 Unauthorized. The `WWW-Authenticate` header of that reply holds a `resource_metadata` URL, which leads to the MCP server's Protected Resource Metadata. That document names one or more authorization servers, and the client picks among them. These are the opening steps of the MCP authorization flow for HTTP in the 2026-07-28 Model Context Protocol specification.